**From SDK callback to painted widget in Qt (Zoom Video SDK, Linux)**

Painting a Zoom raw video frame in a Qt widget ends in `paintEvent`, where a `QPainter` draws the stored pixmap over the widget's `rect()`. That pixmap was set earlier by the `updateFrame` slot through `QPixmap::fromImage`, followed by a call to `update()`. The slot runs because the SDK frame callback emits a copy of the image, `img.copy()`, which the Zoom plugin's guide `raw-data-vs-canvas.md` marks as thread-safe. The signal linking the two sides is `frameReceived(QImage)` on `QtVideoWidget`.

```cpp
void paintEvent(QPaintEvent*) override {
    if (!pixmap_.isNull()) {
        QPainter painter(this);
        painter.drawPixmap(rect(), pixmap_);
    }
}
```